**Q: After Claude has been editing my Roam graph for a while, how do I tell its changes apart from my own?**

Look at the author. Every change that Claude makes through the Roam Research connector is attributed to a distinct "(AI)" author in your Roam graph. The connector's listing in the Claude marketplace gives the reason: AI edits are always easy to find and review. So if you ask Claude to add an entry to a daily note or to edit a block, that change is recorded under the "(AI)" author, and you can check it afterward.